Some technologies are both widely used and critical for their applications, which makes them "Technologies we cannot imagine living without". Six examples are given for this game-changing category: lentiviral delivery, cell sorting and massively parallel sequencing, alongside the famous cases of GFP, CRISPR and AlphaFold. The list belongs to the Technology Development framework of the Optimization Function Selection skill, a reference file of the bio-research plugin in the GitHub repository anthropics/knowledge-work-plugins.